**Q: I assumed Claude Code hooks run with restricted privileges and that editing the settings file activates them right away. True?**

Neither assumption holds. Hooks execute arbitrary shell commands with your own user permissions. And a direct edit to a hook configuration file does not take effect immediately: Claude Code requires you to review it in the `/hooks` menu first. That review step is a safeguard meant to keep malicious code from silently adding hooks to your configuration.

The safeguard has a limit. Once you configure and approve a hook, it runs at your permission level, so consider the risks of a command before you put it in a hook.